`session.status_idle` is the Claude Managed Agents event that reports a session going idle, and its `stop_reason` field explains why. When that reason is `budget_reached`, the session has paused at its spending cap. In a budget pause this event closes the three-part sequence: the per-thread `session.thread_status_idle` events come first, then `session.usage`, then the session-level idle. The event directly before it is always `session.usage`, the snapshot of cumulative usage and tracked list cost.